**Q: What do `tool_deferred_unavailable` and `turn_setup_failed` mean when they appear as `terminal_reason` in the Claude Agent SDK for TypeScript?**

Both values were added in version 0.3.204 of the TypeScript SDK. `tool_deferred_unavailable` means a deferred tool resume found the tool gone. Previously that case produced an `is_error` result with no reason, which lifecycle sweeps read as a clean completion. `turn_setup_failed` means the turn-input builder threw before the turn started. The SDK classifies both as dead turns, so a command consumed by either kind of turn reports the `command_lifecycle` state `cancelled`. Code that tracks outcomes should not count either reason as a successful finish.